Lena, a freelance translator, read a summary of her Claude usage on her laptop and took screenshots so she could reread it on her phone, assuming the phone would produce something different. Later she also wanted a fresh version.

The screenshots are normally unnecessary. Claude's monthly recap is saved, so a user normally sees the same recap for a given period on all their devices. When Lena wants a new one, she clicks the refresh icon next to the range dropdown, the menu at the top that starts on "Past month." That regenerates the recap for the range currently selected, whether that is the past month, past 3 months, past 6 months, or past year.

The recap is available on Free, Pro, Max, and Ultra plans with memory turned on, and not on Team or Enterprise plans.